The MindMeister MCP server gives an AI assistant, once authorized, the ability to search the mind maps a user already keeps in MindMeister and to summarize them. MindMeister's Claude marketplace listing states the aim as letting people "bring map insight into any conversation," so the content of earlier maps can be drawn on while chatting with the assistant.